Some ideas for making a Claude API workload faster get looked at and then left untested. When many changes are compared on an eval in a measured latency search, each such idea still receives a row in the options table, with its status set to "not tried" and a reason given, for example "not asked for". Tags on diffs follow from status, so a diff for a change in this state is labeled *proposed*.